**The phrase "identity token" confuses me. When a workload uses federation to reach the Claude API, is it always the same kind of token, whatever system we use?**

The identity varies with the provider. Workload Identity Federation (WIF) lets a workload authenticate with a short-lived token from your own identity provider, and each provider supplies its own form of identity:

- **SPIFFE or SPIRE:** a JWT-SVID, which is an ordinary signed JSON Web Token. Its `sub` claim is the workload's SPIFFE ID, in the form `spiffe://<trust-domain>/<path>`.
- **Self-managed Kubernetes cluster:** a projected service account token, native to the cluster.
- **Okta:** a service application identity.

Both of the first two can apply to Kubernetes. Pods in a cluster running SPIRE Agent can present JWT-SVIDs, while a cluster without SPIRE can use projected service account tokens.